**Getting more than one page of events from a long Bedrock session**

*Hi! Our agent sessions run for ages and produce tons of events. I tried to think of a way to grab 5,000 in one go from Managed Agents on Amazon Bedrock. Can I just raise the limit?*

Not past 1000. On the beta List Events endpoint for Amazon Bedrock (`GET /anthropic/v1/sessions/{session_id}/events`), the `limit` query parameter sets the most results a page can hold, and both its default and its maximum are 1000. You can lower it but not raise it.

For the rest, paginate. Take the `next_page` value from a response and pass it as the `page` query parameter on the following request. That cursor is opaque, so send it back as you received it instead of building or interpreting it yourself.